**Q: Is one judge call returning a single overall grade enough for a Claude API eval, or is splitting it up worth the extra calls?**

Split it. Score independent properties as separate atomic metrics, for example:

```text
{correct, formatted, concise}
```

Prefer a separate call to the LLM judge (the model doing the grading) for each property.

Compared with one blended, holistic number, atomic metrics are more reproducible, easier to calibrate, and diagnostic. The last advantage shows up as soon as a score moves. A falling overall grade doesn't say what changed, while a drop in `formatted` with `correct` holding steady points straight at formatting.